The Specter plugin for Claude, according to its marketplace listing, helps users spot three things: founders building in stealth, fast-growing companies and emerging investor interest. Specter is a company discovery and research plugin that works directly in Claude using Specter's proprietary data and live signals. These spotting abilities are Specter's own description of what the plugin offers.